**Q: What can I actually change on a saved server from the MCP Inspector CLI?**

The `servers/edit` method updates an existing entry in the catalog, the Inspector's list of saved servers. You pick the entry with `--server`, and you can:

- change its target
- change its `-e` environment values
- change `--cwd`, `--header`, or `--protocol-era`
- turn on `--dpop`, which sender-constrains the server's tokens with DPoP
- rename it with `--rename`

```bash
mcp-inspector --cli --method servers/edit --server my-server --rename my-renamed-server
```

The edit doesn't connect to the server. It works only on the writable catalog, so `--config` is refused. With an in-memory secret store, edits that supply `-e` values and renames are refused as well.